**`/etc/claude-desktop/managed-settings.json`: an SSH example**

`/etc/claude-desktop/managed-settings.json` is Claude Desktop's Linux configuration file. Placed next to an administrator's other settings in that file, the keys below do two things. `sshHostAllowlist` allows hosts in one domain, `*.dev.example.com`, and `sshConfigs` adds one connection with the `id` `build01`, the display name "Build server" and the `sshHost` `build01.dev.example.com`.

```json
{
  "sshHostAllowlist": ["*.dev.example.com"],
  "sshConfigs": [
    {
      "id": "build01",
      "name": "Build server",
      "sshHost": "build01.dev.example.com"
    }
  ]
}
```